**Q: What is the agent supposed to do in QuickDesign's UGC pipeline when two video models could both handle my brief?**

It asks you. The UGC video pipeline in the QuickDesign skill (anthropics/claude-plugins-community) tells the agent not to pick silently when more than one model is viable, for example when a user says "I want Sora 2 for the audio quality" on a single-shot brief of 12 seconds or less. The agent uses the `AskUserQuestion` tool to surface the tradeoff, listing `seedance-2.0-r2v` (Seedance 2.0 reference-to-video) first and marking it `(Recommended)`. One model stays off that list by default: `seedance-2.0-i2v` is not offered as a default-tier alternative and appears only if the user named it themselves.